A developer at a travel agency built a trip assistant in which Claude looks up ferry schedules online. Her Python code loops over the lookup results, and once in a while it crashes because it receives a single object where it expected a list.

The results come from the web search tool, a server tool in the beta Claude Messages API (`POST /v1/messages`). Its outcome appears in the response as a `web_search_tool_result` content block with a `tool_use_id` string, an optional `caller` and a `content` field. That `content` has two possible shapes: an array of `web_search_result` blocks, or one `web_search_tool_result_error` object. Her loop needs to check the shape first. This Python code works on the parsed JSON response:

```python
for block in response["content"]:
    if block["type"] == "web_search_tool_result":
        content = block["content"]
        if isinstance(content, list):
            for result in content:
                print(result["title"], result["url"])
        else:
            print("Search failed:", content["error_code"])
```